**Review of a Claude Ship rollout plan**

A colleague on a Team plan proposed this rollout of Claude Ship's agents for GitHub pull requests. PR Steward and Claude Approvals are in public beta.

```
1. Enable all three agents on every repository on Monday
2. PR Steward: skip spend settings for now
3. Merge .claude/approvals.yml; automatic reviews continue as before
4. Keep GitHub auto-merge on; policy requires no person's approval
```

**Line 1.** Narrow this to one repository and one agent at a time. The order is Code Review first, PR Steward second, and Claude Approvals last.

**Line 2.** PR Steward, the agent that pushes fixes, has no spend limit of its own until someone sets one. The plan also omits the starting setting: at first, the repository should be on **Manual (@claude steward)**.

**Line 3.** The assumption here is wrong. `.claude/approvals.yml` is the Claude Approvals policy file, and after it lands on the default branch, automatic reviews from Code Review normally stop on a pull request unless a matching rule names the `claude/code_review` classifier. Observe mode, where the check reports what the policy would decide, doesn't avoid this; it applies there and to enforced policies. Add the classifier to a rule if the team wants automatic reviews to continue.

**Line 4.** With auto-merge on and a policy that doesn't require a person's approval, a change can merge with nobody acting. A merge queue carries the same risk. Confirm that this is intended before approving the plan.